Ines runs many small agent jobs on Claude Managed Agents for a school district's IT desk, such as tidying device inventories, and each job ends in a pass-or-fail check. She doubts that the least expensive new model can cope with agent work and wants a reference figure before testing.

Anthropic has one for Claude Haiku 5.5. On a Claude Managed Agents task set of 79 tasks, Haiku 5.5 at `medium` effort (the setting that trades cost for intelligence) passed 93% of attempts, at about $0.011 USD per passed attempt. That figure comes from a single run, on Anthropic's tasks and not hers. Haiku 5.5 suits high-volume work with checkable outputs, which describes her jobs, so the next step is to run them on it and divide total spend, failures included, by the passes.